Priya, a platform engineer at a travel startup, is defining an agent in code and wants a complete list of what she can adjust about the way it searches the web before she writes any configuration.

She is using the Anthropic Terraform provider, which is in public beta, and its `anthropic_beta_bedrock_agent` resource, which describes a Managed Agents agent on Amazon Bedrock. Search settings belong in `tools.agent_toolset_20260401.configs.web_search`. That block takes five attributes, and none of them is required:

- `allowed_domains` limits results to listed hosts and their subdomains.
- `blocked_domains` excludes listed hosts and their subdomains.
- `enabled` decides whether Claude has the tool.
- `permission_policy` controls whether calls are auto-approved or require confirmation.
- `user_location` gives an approximate location for localizing results.

Priya can set only the ones she needs, with one restriction: `allowed_domains` and `blocked_domains` cannot be combined.